**Questions from a team drafting content for the Claude Connectors Directory**

*Can Anthropic tidy up our detail card description?*
No. The connector's author writes that description in the submission portal at claude.ai/directory/manage, and Anthropic can't edit it.

*Can we reword the disclaimer shown on our connector card?*
That text is general and isn't customizable per partner.

*Our designer wants a starting layout for the screenshots. Is there one?*
For an MCP App, meaning a remote MCP server that surfaces interactive UI, a carousel template is available in the Anthropic MCP Apps Figma community file at https://www.figma.com/community/file/1597641111449594397/mcp-apps-for-claude.

*What should we write for the Use cases step?*
Three things. Describe the primary use cases. State what users need before they can connect, such as accounts, plans or other setup. Say whether the connector reads data, writes data, or does both.

*Who gets named in the Company step?*
It asks for a primary contact for review updates, together with the company's name and website.

*We also ship a local server. What must its privacy policy say?*
A local connector's policy has to cover how data is collected, how it is used and stored, sharing with third parties, data retention, and contact information. A policy that is missing or incomplete brings immediate rejection. A local server can't be submitted alone, so it goes into the directory as part of a plugin.